**"Rings" in the Claude tutorial "Build a tool-using agent"**

Rings are the five stages of "Build a tool-using agent", a Claude Platform tutorial that moves from a single tool call to a production-ready agentic loop while building a calendar-management agent. Each ring adds exactly one concept to the one before it and is a complete program that runs in a fresh file without earlier code. Ring 1 uses one tool in a single turn. By the end, the loop written by hand has been replaced with the tool runner, an SDK abstraction.